**Fast mode cleanup: one Messages service, one managed agent**

*Both run Claude Opus 5 with `speed: "fast"`. Moving them to Claude Fable 5.2. Same edit for each?*

The edits differ. In Claude Managed Agents, remove `speed: "fast"`. In Messages API requests on the Claude API, keep it only when fast mode is available for the model you move to, and Claude Fable 5.2 supports it there.

If you keep it, redo your cost baseline: fast mode on Claude Fable 5.2 is $16 USD per million input tokens and $80 USD per million output tokens, against $10 USD and $50 USD for Claude Opus 5 in fast mode. Claude Fable 5.2 doesn't need the `fast-mode-2026-02-01` beta header, and requests that still send it keep working.